The Crypto.com plugin is a listing in the Claude marketplace, found at claude.com/marketplace/plugins/crypto-com. It can be added to Claude from that page through an "Add to Claude" link. According to the listing, it provides real-time price quotes, order books, conversions, candlestick charts and more for cryptocurrency tokens, with the data coming from Crypto.com. Its short tagline reads "Real time prices, orders, charts, and more for crypto".